**The NJMMIS Billing Supplements are New Jersey's actual Medicaid manuals, correct?**

No. The state Medicaid policy checklist in the fraud-detection skill of Anthropic's anthropics/healthcare repository treats them as separate things. It says New Jersey's true manuals are N.J.A.C. 10:49+, hosted on LexisNexis and available in HTML only. The NJMMIS Billing Supplements are a different set of documents on njmmis.com. They sit behind an ASP.NET dropdown postback, a menu whose selection is submitted back to the server, and it covers 28 provider types. The supplement PDFs themselves are at addresses of this form, and the checklist notes that curl works for them:

```
?document=<file>.pdf
```